Printing a line such as "spent X of Y" for a handful of Claude Enterprise members requires their caps, a safe way to get each user ID, and a label for members who have no cap. A null `amount` means unlimited, so Python's `or` operator substitutes that word. The user ID is read from `scope.user_id` once the scope's type is confirmed as `"user"`. All of the rows come from one Spend Limits API method, `client.beta.organization.spend_limits.effective.list`, given `user_ids` and `limit=100`.

```python
import anthropic

client = anthropic.Anthropic()

member_ids = ["user_01AbCdEfGh", "user_01JkLmNoPq"]

for effective_limit in client.beta.organization.spend_limits.effective.list(
    user_ids=member_ids, limit=100
):
    if effective_limit.scope.type == "user":
        amount = effective_limit.amount or "unlimited"
        print(effective_limit.scope.user_id, effective_limit.period_to_date_spend, amount)
```